Agnieszka has edited text with vim keys for fifteen years, and she uses them when writing prompts in Claude Code. Halfway through a long prompt she wants to highlight a stretch of words, or a few whole lines, and act on them together as she would in her editor.

Claude Code 2.1.118 made that possible by adding two vim modes. Visual mode is entered with lowercase `v`, and visual-line mode, which works by whole lines, is entered with uppercase `V`. Both come with selection, operators and visual feedback.

In practice, Agnieszka presses `v` or `V`, extends the selection, watches the feedback to see what is selected, and applies an operator to it. If the keys do not start a selection in vim mode, she should check that her version is 2.1.118 or later.